Three weeks ago, Raj rushed through tailoring Claude's Sales plugin for his regional team. Some outputs now sound like his company while others still read like boilerplate, and he can't remember which parts he skipped. He has started opening the instruction files one at a time to look for gaps.

Claude can find them for him. The skills in a pre-built plugin (a role's skills and connectors in one package) start as generic templates, and a first customization pass doesn't need to cover everything. To see what's still generic, Raj starts another customize session by opening his plugins, selecting the plugin, and choosing Edit with Claude from its menu. Then he asks:

```
what placeholders are left in this plugin?
```

He can supply the missing tools, standards, or reference documents in that conversation and save the plugin to keep the changes.